# Briefing: what the Claude Code ROI report contains

**Subject.** The GitHub repository anthropics/claude-code-monitoring-guide, titled the Claude Code ROI Measurement Guide (ROI meaning return on investment), includes a ready-made prompt in report-generation-prompt.md. It is written for Claude Code's Linear MCP integration, through which Claude Code works with a team's Linear data, and its purpose is to generate comprehensive productivity reports.

**Requested structure.** The prompt asks Claude for a report in seven numbered parts:

1. Executive summary with velocity improvements
2. Usage patterns and engagement metrics
3. Linear issue completion metrics (use actual Linear data)
4. Cost analysis with visualizations
5. Actionable insights based on tool usage patterns
6. Productivity comparison (before/after Claude Code)
7. Recommendations for optimization

Part 3 is the one that names where its data must come from: the issue completion metrics are to use actual Linear data. Part 6 sets productivity before Claude Code against productivity after it.

**Format instructions.** Two sentences close the prompt: "Use Mermaid diagrams for visualizations. Reference specific Linear ticket IDs where relevant." The first fixes Mermaid as the diagram format for visualizations, such as those requested in the cost analysis. The second asks Claude to cite individual Linear tickets by ID, with relevance as the condition for doing so.

**Where to see a result.** A sample report that the prompt generated is saved in the same repository as sample-report-output.md.